**Q: I've heard Anthropic has something for turning a finished design into a document engineers can build from. What is it, and when should I use it?**

You're thinking of the `design-handoff` skill, part of the design plugin in Anthropic's GitHub repository anthropics/knowledge-work-plugins. It generates developer handoff specs from a design, meaning the documentation a designer passes to the developers who will implement the work. Its description says to use it when a design is ready for engineering and needs a spec sheet. That sheet covers layout, design tokens (named references for things like colors, typography and spacing), component props, interaction states, responsive breakpoints, edge cases and animation details.